Before trying to delete a generated file through the Claude Compliance API, check the prefix of its ID in the chat message's `generated_files` array. Entries there carry one of two forms, and for one of them no standalone delete exists. Sending that form to `/v1/compliance/apps/chats/files/*` only produces a 400 `Invalid claude_file_id format` error. The files that cannot be deleted individually are those with a `claude_gen_file_...` ID.